Back from two weeks of leave, a school principal opens her email and finds far more messages than she can read before her first meeting. What she needs first is a way to tell which ones require her.

Claude for Outlook, which Anthropic announced in public beta for all paid plans, brings Claude into the inbox. The principal asks Claude to triage her inbox, meaning to sort it by what each message calls for. Claude divides the messages three ways: what needs her response, what Claude can draft for her, and what is noise. She can start on the first group herself. For the second group, replies land as drafts in Outlook's compose pane, and none of them goes out until she clicks send.